To give Claude a task from the Claude Desktop app, the "Home" tab at claude.ai, or Claude for iOS or Android, go to the message box where regular conversations begin, because chat and Claude Cowork share one home. Choose "Cowork" at the bottom left and describe what needs doing, or choose "Chat" to return to ordinary conversation. A missing Cowork option on desktop or mobile calls for an app update. The exception is the new Claude experience: it merges chat and Cowork, so a task is simply described in any conversation.